# Interview question: a C# service that pauses after threshold compaction

**Question.** A C# backend talks to Claude Sonnet 5.5 and returns thinking blocks on every turn. It pauses after compaction at a token threshold and keeps the last few turns. What happens to their thinking, and what are the fixes?

**Model answer.** Claude Sonnet 5.5 has preserved thinking, so it applies a prefix check that ties each thinking block to the conversation preceding it. Turns kept by pausing after threshold compaction fail that check. Two related designs fail identically: turns retained after a cut, and turns Claude wrote while the service's own code summarized in the background.

There are two ways to keep sending those turns:

1. Filter out their `thinking` and `redacted_thinking` blocks and leave all remaining blocks in place.
2. Set `thinking.block_binding.prefix_mismatch_behavior` to `"drop_block"` on every request that contains them. This beta setting needs the `thinking-binding-controls-2026-08-01` header.

Neither restores the reasoning. Claude reads the turns without it, and output tokens can rise.

**Follow-up: is option 2 always available?** Not on this model. Claude Sonnet 5.5, like Claude Haiku 5.5, accepts `block_binding` only when thinking is `{"type": "adaptive"}`. Under another thinking setting, the choices are to make every condition for kept thinking hold or to remove those blocks from the kept turns.

**Follow-up: what are the fields called in C#?** The C# SDK, like the Go SDK, uses `BlockBinding`, `PrefixMismatchBehavior` and `InputTransformations` for `block_binding`, `prefix_mismatch_behavior` and `input_transformations`. A colleague working in Java or PHP would write `blockBinding`, `prefixMismatchBehavior` and `inputTransformations`.